`client.beta.messages.tool_runner` creates the Ruby SDK's beta tool runner for the Claude API, which can be driven one turn at a time. `next_message` advances a single turn, and once it returns, that turn's assistant message and tool result are already in `runner.params[:messages]`. `run_until_finished` completes the rest. `GetWeather` below is a tool class you define.

```ruby
runner = client.beta.messages.tool_runner(
  model: Anthropic::Model::CLAUDE_OPUS_5_6,
  max_tokens: 1024,
  max_iterations: 10,
  tools: [GetWeather.new],
  messages: [{role: "user", content: "What's the weather in San Francisco?"}]
)

message = runner.next_message
puts message.content

runner.run_until_finished
```